Printing the text of a Claude API reply in Python calls for a loop and a check. The reply from the Anthropic Python SDK's `client.messages.create` comes as a list of typed objects called content blocks, where a `ThinkingBlock` or `ToolUseBlock` may appear as well as a `TextBlock`. Test whether `.type` equals `"text"` first, and only then access `.text` on the items of `response.content`.

```python
response = client.messages.create(
    model="claude-opus-5-6",
    max_tokens=16000,
    messages=[{"role": "user", "content": "What is the capital of France?"}],
)
for block in response.content:
    if block.type == "text":
        print(block.text)
```